Weeks of chat have piled up in a novel-outlining companion, which keeps each book on a Claude API message thread. Today's answer from `claude-fable-5-1` is unfinished, no usable token came with it, and the context window is full.

The app enables Resumable Messages (beta, header `resumption-2026-10-08`), which continues a turn with a resumption token. With a full context window and no token, the remedy is to shorten the conversation and start the turn again: no token, none of the turn's blocks, and its output removed from the display.

The thread adds a rule. A tokenless recovery sends the full conversation in a new create request, unless the only change is an added `user` message. Starting again therefore takes a new create request. If the app adds only a `user` message and that request returns `thread_not_found`, it also switches to a new create request with the full conversation.